# Memo to the database administrator: preparing PostgreSQL for self-hosted Claude Managed Agents

We plan to run two self-hosted Claude Managed Agents servers with `store.backend: postgres`. The settings below apply only in that mode, and several depend on choices that you make.

**Connection strings.** The required one is `store.database_url` (`CMA_STORE__DATABASE_URL`). Three more are optional, and each copies `store.database_url` when left unset:

- `store.control_database_url` carries the server's own upkeep connections, its heartbeat among them.
- `store.listen_database_url` carries the single connection on which the server listens for notifications.
- `store.migrate_database_url` is what the server's `migrate` command connects with.

**The pooler.** Please tell us whether the main string goes through a connection pooler in transaction mode. A pooler in that mode cannot carry the notification listener or the `migrate` connection. If it is in the path, we need strings that bypass it for `CMA_STORE__LISTEN_DATABASE_URL` and `CMA_STORE__MIGRATE_DATABASE_URL`, because otherwise both inherit the pooler's address.

**Roles.** If you want `migrate` to run as one role and the servers as another, send us the name of the servers' role. We will put it in `store.migrate_grant_to` (`CMA_STORE__MIGRATE_GRANT_TO`), and every migration will then grant that role the privileges it needs. Should we deploy on Kubernetes, the name goes in the chart's `migrate.grantTo` value instead.

**Load.** `store.pool_max_conns` limits the connections that one server's pool opens. At the default of `24`, our two pools can open 48 between them. We can lower it, but not below `4`. Expect frequent queries as well: every `store.event_poll_interval` (default `25ms`), each server asks for the latest events in the sessions its clients are streaming. A longer interval means that events recorded by the other server can take about that long to appear in a stream.